**Q: I tried to find a top-level permission setting on `BetaAgentNewParams` and got lost in long type names. How deep is the auto policy nested in Go?**

Look inside the agent toolset entry of `Tools`. For Claude Managed Agents, the toolset has a `DefaultConfig`, that config has a `PermissionPolicy`, and the policy is a union. Setting its `OfAuto` variant to an empty `anthropic.BetaManagedAgentsAutoPolicyParam` selects the auto policy as the toolset's default:

```go
Tools: []anthropic.BetaAgentNewParamsToolUnion{
    {
        OfAgentToolset20260401: &anthropic.BetaManagedAgentsAgentToolset20260401Params{
            DefaultConfig: anthropic.BetaManagedAgentsAgentToolsetDefaultConfigParams{
                PermissionPolicy: anthropic.BetaManagedAgentsAgentToolsetDefaultConfigParamsPermissionPolicyUnion{
                    OfAuto: &anthropic.BetaManagedAgentsAutoPolicyParam{},
                },
            },
        },
    },
},
```

Read the path as toolset, then `DefaultConfig`, then `PermissionPolicy`, then `OfAuto`. The whole block goes into the params you pass to `client.Beta.Agents.New` in the Go SDK.